Shell scripts often need just one field of a response, such as an agent's name, as bare text. In the Anthropic CLI (`ant`) this takes two steps on the same command line. A GJSON path narrows the response to the field, and a jq-style raw mode drops the quotes around a string result. The path goes to `--transform`, and the raw mode is `-r`, also written `--raw-output`.

```sh
NAME=$(ant beta:agents retrieve --agent-id agent_01... --transform name -r)
```